**Which status appears when your own Claude API spend limit is reached**

Suppose you configured a spend limit for your organization or for one of its workspaces, and usage has now reached it. Requests to the Claude API then fail with HTTP 400, the status that otherwise reports format or content problems. If the limit belongs to the Claude Code workspace, be prepared for HTTP 429, because limits there can produce that status instead.